**Q: We already exempted `804820989669` in our resource control policy for Enterprise Frontier Safeguards storage. One workspace also has its own AWS KMS encryption key attached. That's covered by the same exemption, right?**

No, that key is called from a different account. When a workspace on Claude Platform uses a customer-managed encryption key in AWS KMS, Anthropic calls it from AWS account `915198916910`. The account `804820989669` is the one from which Anthropic assumes the IAM roles for customer-owned storage, the Enterprise Frontier Safeguards (EFS, beta) feature that keeps Sealed Safety Data in your own Amazon S3 bucket.

If the statement in your resource control policy (RCP) that denies outside principals covers AWS KMS actions, list `915198916910` under `aws:PrincipalAccount` too, alongside `804820989669`.